**Location of `org-plugins/` on each platform**

The organization plugins directory, `org-plugins/`, is the system-wide folder from which Claude Desktop on 3P loads an organization's plugins. Its path depends on the device's platform:

| Platform | Path |
| - | - |
| macOS | `/Library/Application Support/Claude/org-plugins/` |
| Windows | `C:\Program Files\Claude\org-plugins\` |
| Linux | `/etc/claude-desktop/org-plugins/` |

The Linux path applies to Claude Desktop 18.35363.0 or later. Use the path that matches each device.